`server.config` is a value of the server Helm chart for self-hosted Claude Managed Agents, and on Kubernetes it serves as the server's YAML settings file. An operator changes it by editing the Helm values file. Docker Compose deployments have a direct counterpart, a file called `compose.config.yaml`, which is found in the extracted release archive next to `docker-compose.yml`. In both cases the server reads its file-based settings from that one location.